`user.tool_confirmation` is the Claude Managed Agents event that approves or denies a tool call that has paused for approval. Such a pause arises in two cases: under the `always_ask` setting, or under `auto` when the server reached no determination about the call. The client sends the event with `POST /v1/sessions/{id}/events`, and it serves for a denial as well as for an approval.